If a Claude Code session resumed from an SSH host in Claude Desktop fails to start, and a corporate launcher starts Claude Code on that host, check where the launcher directs requests. `/resume` needs them to go directly to Amazon Bedrock, and a proxy or gateway address set by the launcher prevents the session from starting. An example is such an address placed in `ANTHROPIC_BEDROCK_BASE_URL`.